Last week freelance developer Owen committed a broken Claude Code slash command file and only noticed days later. He would like Git to stop him before that happens again.

A pre-commit hook, a script Git runs before recording a commit, does the job. The command-development skill in the plugin-dev plugin (anthropics/claude-plugins-official) supplies one in its testing-strategies reference, saved as `.git/hooks/pre-commit`. Its core:

```bash
COMMANDS_CHANGED=$(git diff --cached --name-only | grep "\.claude/commands/.*\.md")

if [ -z "$COMMANDS_CHANGED" ]; then
  echo "No commands changed"
  exit 0
fi

for cmd in $COMMANDS_CHANGED; do
  echo "Checking: $cmd"

  if ! ./scripts/validate-command.sh "$cmd"; then
    echo "ERROR: Command validation failed: $cmd"
    exit 1
  fi
done
```

The script looks only at staged command files. If none changed, it exits 0. Otherwise it runs `./scripts/validate-command.sh`, the reference's structure check, on each file and exits 1 at the first one that fails, naming that file in the error.